**Why a call is still blocked or prompted after a hook allows it**

If your Claude Code PreToolUse hook returns `"allow"` and the tool call is refused anyway, look for a deny rule that matches the call; it may come from managed settings. If you get a prompt instead, a matching ask rule may be the cause, since ask rules prompt after either an `"allow"` or an `"ask"` from the hook. Hook decisions don't bypass permission rules, whether the hook lives in a settings file or in a plugin's `hooks/hooks.json`. This ordering is Claude Code's deny-first precedence.